**Picking a name for our third MCP tunnel install: `mcp-tunnel`, `tools-gw`, or something else?**

*Helm, Claude Enterprise MCP tunnel stack. An install called `mcp-tunnel` is already live.*

Neither of those two works well. Reusing `mcp-tunnel` can replace the stack that's running, so leave that install alone. `tools-gw` has the opposite problem: when a release name doesn't contain `mcp-tunnel`, the Deployment, Secret, and Job names start with `<release-name>-mcp-tunnel`. Yours would begin with `tools-gw-mcp-tunnel`, and the documented commands wouldn't find them.

Choose a name that is different from the existing one and still includes `mcp-tunnel`, such as `mcp-tunnel-3`. Use it in place of `mcp-tunnel` in each step and command for the new install only.